**Q: My manager wants to know what we'd actually gain day to day from Claude Cowork. Where is the time saving supposed to come from, and does it change anything besides speed?**

Anthropic's Claude Cowork product guide claims hours back in your week, and it names where they come from: Claude tackles the context-gathering and tedious work that you would usually skip or push off. The guide also makes a claim about the basis of decisions. It says that with Claude Cowork, a version of Claude that reads and writes files on your computer and uses your connected work apps, decisions are grounded in everything relevant, "not just the three tabs you happened to have open." Both points are Anthropic's own description of the product in practice.